**Our bootstrap server returns `installedUpdateEnforcementEnabled`, and an MDM profile sets `installedUpdateEnforcementHours`. Claude Desktop never restarts. What did I miss?**

Splitting the keys is the likely cause. In a third-party (3P) deployment, these two keys make Claude Desktop restart itself onto a newly installed version, and they belong in the same place as `disableAutoUpdates`, such as the same MDM profile or configuration file.

If an MDM profile that sets only app-behavior keys sets `installedUpdateEnforcementHours`, the device ignores `installedUpdateEnforcementEnabled` from every other source, including a configuration file or a bootstrap server. Your server's value is then never used. Set `installedUpdateEnforcementEnabled` to `true` in that same MDM profile too.